Wanjiru wanted her Claude Code mod to look only at shell commands that might change files. She put `isReadOnly: false` in the filter she passes when registering the hook, and now her code is silent for every command.

That filter is the matcher, and a `tool.check` hook (the handler for Claude Code's decision on whether a tool call may run) never runs when its matcher has `isReadOnly: false`. `e.isReadOnly`, which requires Claude Code v2.1.304 or later, is either `true` or absent. The matcher works for read-only calls only, as in `on('tool.check', { tool: 'Bash', isReadOnly: true }, hook)`. For calls that aren't read-only, she tests the field in the JavaScript hook body:

```javascript
on('tool.check', { tool: 'Bash' }, async ($, e, next) => {
  const decided = await next(e)
  if (!e.isReadOnly) $.ui.log('Not read-only: ' + e.input.command)
  return decided
})
```